`default` is an optional keyword available on every property type in a Model Context Protocol (MCP) form mode elicitation schema: strings, numbers, booleans and enums. It gives the user a sensible starting point for a field. According to the 2026-07-28 specification, clients that support defaults SHOULD pre-populate form fields with these values, so the field below would begin at 50 in such a client.

```json
{
  "type": "number",
  "title": "Display Name",
  "minimum": 0,
  "maximum": 100,
  "default": 50
}
```